**Who pays when a member speeds up a Claude Tag channel thread**

When a member sends `@Claude !fast` in a Slack channel thread, the organization pays for the quicker output, the same way it pays for the rest of Claude Tag's work in channels. Each token costs more in that thread, because the work is charged at a separate set of prices, the fast mode rates. The feature the member turned on is called fast mode.